**Building a cost dashboard. What fields come in the Managed Agents `session.usage` event, and are the numbers deltas or totals?**

They are totals. In Claude Managed Agents (beta), `session.usage` is a snapshot of the session's cumulative usage. It carries:

- token totals
- `list_cost`, the consumption priced at public list rates
- `active_seconds`, the running time
- `server_tool_use` request counts
- the session's `budget`, if the session has one

The two counts inside `server_tool_use` behave differently. `web_search_requests` is priced into list cost per request. `web_fetch_requests` reads `0`, because web fetch requests carry no per-request charge and aren't metered, so a dashboard can't use that field to count fetches. Java and PHP spell these fields in camelCase (`serverToolUse`), and C# and Go capitalize them (`ServerToolUse`).